A gearbox fails six days after a contractor fitted a new part in it. The maintenance lead has years of records on the unit and wonders which entries deserve her attention. She also has a second machine down, brand new, with no records at all.

In Anthropic's Claude for Manufacturing plugin, the breakdown-diagnosis skill reads maintenance history for what has broken before, what fixed it and what has been replaced recently. It weights recency and symptom similarity together. A part replaced last week bears on a failure this week in a way a five-year-old record does not, both because it may be the cause and because it may have been installed wrong.

For a new asset with no history, the skill falls back to the manufacturer's manual and to sibling assets of the same model, and Claude states which it used.